**Long chat started on Claude Sonnet 5.5, finishing it on Claude Haiku 5.5 to cut cost. Does Haiku use the earlier reasoning?**

It doesn't. When a conversation is replayed, the Claude API checks whether the current model reads thinking blocks from the model that produced them, and Claude Sonnet 5.5 is not on Claude Haiku 5.5's list. Claude Haiku 5.5 can use thinking written by Claude Sonnet 5, Claude Opus 4.8, Claude Haiku 4.5 and models older than those. It can't use blocks from Claude Sonnet 5.5, Claude Opus 5, Claude Opus 5.5, or any Claude Fable or Claude Mythos model. Watch the version numbers: a chat begun on Claude Sonnet 5 would carry its reasoning over, while yours, begun on Claude Sonnet 5.5, won't.